**Q: Honestly, I keep forgetting to tell my Claude Code subagent to save what it learned. Is there a way to make it keep its own notes without me nagging every time?**

Yes. Write memory instructions directly into the subagent's markdown file, the file that holds its frontmatter and system prompt. The subagent then proactively maintains its own knowledge base. Wording like this works:

```markdown
Update your agent memory as you learn the team's preferences, project
constraints, and the reasons behind key decisions. This builds up
institutional knowledge across conversations. Write concise notes about
what you learned and why it matters.
```

The subagent also needs the `memory` frontmatter field (`user`, `project` or `local`), which gives it a directory that persists across conversations. That field does nothing when auto memory is turned off with `autoMemoryEnabled` or `CLAUDE_CODE_DISABLE_AUTO_MEMORY`.